A backend developer at a training session opens a coding assistant inside an exercise folder and asks it to fix the inventory agent. She wonders whether it will just rewrite the code and leave her no wiser.

The folder is `agent-decomposition` in the GitHub repository anthropics/cwc-workshops, home of the StockPilot workshop (Code with Claude 2026, Workshop W5). It contains a `.claude/CLAUDE.md` file of instructions for Claude Code. That file tells Claude Code it is pairing with someone who came to learn the tool → skill → subagent decision framework by decomposing an inventory agent. Its direction about requested edits reads: "Make them — but treat every edit as a teaching moment." She can therefore ask for changes directly, and Claude Code is instructed both to make them and to teach through each one. The workshop materials are not maintained and do not accept contributions.